**Configuring `max_retries` at two levels in the Anthropic Python SDK**

The `max_retries` option controls the Anthropic Python SDK's automatic retries of failed Claude API requests, and its default is 2. Passed to the `Anthropic` constructor, it sets the value for all requests made by that client, and `0` disables retries. Passed to `client.with_options()`, it overrides the value for a single request.

```python
from anthropic import Anthropic

client = Anthropic(max_retries=0)  # no retries on this client

client.with_options(max_retries=5).messages.create(
    max_tokens=1024,
    messages=[{"role": "user", "content": "Hello, Claude"}],
    model="claude-opus-5-6",
)
```